Before delivering a span to an OpenTelemetry destination, the Anthropic API shortens any content that exceeds the destination's per-span byte limit. A destination may have its own limit, or it may be bound only by the API's maximum. The Anthropic Terraform provider's `anthropic_telemetry_destination` data source reports this limit as the Number `traces.max_content_bytes`, which reads `null` in the second case.